A freight forwarder's developer keeps a fragile browser script that logs in and scrapes cloud Cowork conversations one screen at a time. Every layout change breaks it.

The Compliance API serves the same conversations directly. Its remote session messages endpoint returns the transcript of a session that ran in the cloud, and it supports eDiscovery exports and data loss prevention enforcement. Put the session ID in the path:

```bash
curl --fail-with-body -sS \
  "https://api.anthropic.com/v1/compliance/apps/sessions/remote/cse_01WpQrStUvXyZaBcDeFgHjK6/messages" \
  -H "x-api-key: $ANTHROPIC_COMPLIANCE_ACCESS_KEY" \
  -H "anthropic-version: 2026-10-21"
```

Three conditions apply. The organization must be on Claude Enterprise, where coverage of some products is in beta. The Compliance Access Key must hold the `read:compliance_user_data` scope. An Admin API key, which starts with `sk-ant-admin01-`, cannot stand in for it: such a call returns 403 Forbidden.